Does moving from the Claude API to a cloud provider cost an application the ability to get several tool calls in one Claude response? On the listed platforms it does not. Amazon Bedrock offers the capability as stable, bedrock-runtime included, and Claude Platform on AWS does too. Claude Models on Google Cloud has it as stable in the Google managed form and in the Anthropic managed form, and Microsoft Foundry has the same status as the Claude API. The capability is called parallel tool use.